A screen video shows which of two options a person picked, but not how they decided, and it shows a skipped step without the reason. Speaking aloud fills that gap when recording a skill in Cowork in Claude for Mac (Pro, Max, Ultra, and Team plans). This narration is captured as long as the microphone stays on. Anyone who wants silence or another input device can change that with the microphone control.